For a seminar on media and childhood, a university lecturer wants to build one class session around each of several questions. At what age do the rules for young users change? When is a parent's permission involved? What limits apply to advertising, and how are the rules enforced?

Those questions match the subjects of neimo., k-ID's regulatory research assistant for children's digital safety, available as a plugin in the Claude marketplace. It answers questions on five topics: age thresholds, parental consent, data protection, advertising limits, and enforcement. It does so across 200+ markets.

The lecturer can map her sessions onto that list. Her age question falls under age thresholds, the permission question under parental consent, the ads question under advertising limits, and the last under enforcement. Data protection is the fifth topic, which could fill another session. She adds the plugin with "Add to Claude" on the neimo. page.